Server-side tools, agent infrastructure and Claude Managed Agents are all unsupported for Claude on Amazon Bedrock's `bedrock-runtime` endpoint. The server-side tools in question are code execution, web search, web fetch and advisor. Agent infrastructure refers to Agent Skills, the MCP connector and programmatic tool calling. Tool use itself, including the Bash and text editor tools, is supported.